**Tags in the Timebase Historian: defining, naming and analyzing them**

A time series historian stores values over time so that they can be queried later. Timebase Historian is one such product, and it is offered as a plugin in the Claude marketplace, where the listing says it was built for easy adoption, fast industrial data ingestion and millisecond queries. Its data is arranged in datasets, which contain tags. Three of the plugin's skills show what happens to a tag: it is defined, it is named, and its history is examined.

Definition belongs to the `manage-tags` skill, which creates datasets and adds or edits tags. A new dataset is created with its retention. A new tag is added with a data type, a description and units. When an existing tag's details need changing, this skill makes the edit.

Naming belongs to the `tag-naming` skill, which follows industrial ISA conventions when it reads or writes a Timebase Historian tag name. Identifiers such as FIC-101, TT-205 and LAH-301 are examples of ISA-5.1 instrument identification. The skill also uses the equipment hierarchy of ISA-95 and ISA-88. Because it works in both directions, it serves for interpreting an existing name as well as for composing a new one.

Examination belongs to the `analyze-history` skill, which reads process history from the Timebase Historian and analyzes it. Its subjects include trends, averages, and minimum and maximum values. It also totals running or stopped time, identifies when something changed, and compares one tag with another or one period with another.